**How to add a subagent with the Claude Agent SDK in Python**

A subagent is a specialist agent that your main agent calls through the Agent tool. These steps follow the Claude Cookbook's chief of staff example (published September 12, 2025).

**1. Define the subagent.** Create one markdown file per subagent in `.claude/agents/`, for example `.claude/agents/financial-analyst.md`. Its frontmatter has three fields: name, description and tools. The file also holds the subagent's system prompt. Write the description with care, because it helps the main agent judge when to invoke this subagent.

**2. Allow delegation.** Put `"Agent"` in `allowed_tools`.

**3. Explain how to delegate.** Give the main agent this instruction in its system prompt, or state it more generally in its CLAUDE.md, the project file that serves as persistent memory and instructions.

Steps 2 and 3 appear together in this notebook cell:

```python
from claude_agent_sdk import ClaudeAgentOptions, ClaudeSDKClient

MODEL = "claude-opus-5-5"
messages = []
async with ClaudeSDKClient(
    options=ClaudeAgentOptions(
        model=MODEL,
        allowed_tools=["Agent"],
        system_prompt="Delegate financial questions to the financial-analyst subagent. Do not try to answer these questions yourself.",
        cwd="chief_of_staff_agent",
        setting_sources=["project", "local"],
    )
) as agent:
    await agent.query("Should we hire 5 engineers? Analyze the financial impact.")
    async for msg in agent.receive_response():
        messages.append(msg)
```

`cwd` points at the project directory, and `setting_sources` selects the filesystem settings to load.

**What the main agent sends.** You do not write the tool call yourself. When the main agent chooses to delegate, it calls the Agent tool with parameters like these:

```json
{
  "description": "Analyze hiring impact",
  "prompt": "Analyze the financial impact of hiring 5 engineers...",
  "subagent_type": "financial-analyst"
}
```

`subagent_type` identifies the subagent, while `description` and `prompt` state the job.